To manage as code which users belong to a Workspace in an Anthropic organization, a Terraform configuration has to state three things: which user, which Workspace, and what role the user holds there. The Anthropic Terraform provider (`anthropics/anthropic`, released as a public beta) takes these as the required string arguments `user_id`, `workspace_id` and `workspace_role`. The resource that accepts them is named `anthropic_workspace_member`, and none of the three can be omitted.

```terraform
resource "anthropic_workspace_member" "example_workspace_member" {
  user_id        = "user_01WxYzAbCdEfGhJkMnPqRsTu"
  workspace_id   = anthropic_workspace.example_workspace.id
  workspace_role = "workspace_user"
}
```